The `platforms` module of the Anthropic SDK for Rust contains one module for each cloud platform. Every such module has its own `Client` and sits behind a cargo feature, a named option that is switched on when the crate is built. The methods that a platform supports are listed by a maintainer in the config of the repository's code generator. According to the repository's `CLAUDE.md`, features are additive, and the docs show the feature that each item needs.